Claude for Outlook, the add-in that integrates Claude into the Outlook inbox and calendar, is generally available on four plans: Pro, Max, Team, and Enterprise. The Free plan is excluded. A second route exists as well: Claude for Outlook is generally available to people who connect through a third-party platform, and on that route the add-in can be used without a Claude account.